The entity-compliance skill in Anthropic's corporate-legal plugin attaches a caveat to its reference table of filing deadlines. Those deadlines reflect publicly available requirements as of the skill's build date, and state filing requirements and due dates can change. The skill therefore warns: "Always confirm deadlines with your registered agent or directly with the relevant Secretary of State before relying on them for compliance purposes."